**Admin API switched EFS on. Is a profile included?**

*Scripted the enablement of Enterprise Frontier Safeguards with the Admin API. I figured the user profile gets handled as part of that. Does it?*

Don't count on it. If your application has no approved user profile and you turned on Enterprise Frontier Safeguards (EFS) with the Admin API, two tasks remain for you: create an `application` user profile, then request EFS approval for it. That is the same procedure as when the Claude Console didn't ask about end users. Approval requests go to your Anthropic account team, or to Anthropic sales if you have none.

This applies to the whole-application path on Claude Platform. If a profile is already approved for your whole application, keep using that one.